**Stopping Claude from keeping notes about staff across a whole fleet**

An IT administrator at a logistics firm sees token use rise after an app update and wants Claude to stop keeping notes about every employee. The firm runs Claude Desktop on third-party (3P), which sends conversations to the firm's configured inference provider.

The notes are memory: short Markdown files in which Claude records working preferences, project context, and corrections. In Claude Desktop 20.24353.0 or later, Claude checks after an answer whether to save something, and each check sends the conversation to the provider again.

To switch memory off for everyone, she adds `mcp__memory` to the `disabledBuiltinTools` configuration key. The entry works in Claude Desktop 19.9903.0 or later. Earlier versions leave memory on, so laptops on older releases need an update before the entry takes effect.